Keeping a cloud session's conversation in its proper sequence requires no client-side sorting. The Compliance API, which serves remote session transcripts to Claude Enterprise organizations, delivers messages oldest first by default, and that delivered sequence is the one to preserve. Ordering them again by `created_at` can misplace messages: the field is a commit timestamp, and two consecutive messages may carry equal values or values slightly out of order. When you want the newest message at the top, have the messages endpoint reverse the list by passing `order=desc`.